**Powering off the machine: costs to other sessions**

Powering off a node's machine stops a self-hosted Claude Managed Agents sandbox pod that still shows `Terminating` on Kubernetes. The effects reach past that one pod. The node's other pods end too, and their commands can run again. Every session on the node waits until the node is repaired or deleted. Take this step if you can't wait, and keep the order: power off the machine first, then delete the node.